Managed Agents doesn't offer the display setting for progress updates, the short notes that Claude writes between tool calls. An agent has no `thinking` field, and the setting lives inside that field. The beta value `thinking.display: "updates"` therefore works only on the Messages API. To follow what a Managed Agents agent is doing, use session events.